# Worked Example: Scopes for a Zoom Admin Dashboard

Suppose a developer is building a dashboard that displays meetings, user profiles and analytics for everyone in a Zoom account, and that changes nothing. The OAuth scopes reference in the Zoom plugin, a partner-built Claude plugin in the anthropics/knowledge-work-plugins repository, supplies the choices. Scopes are permissions requested during OAuth authorization.

**OAuth type.** For an admin dashboard covering all users, the reference recommends Admin OAuth with a scope such as `meeting:read:admin`. Admin OAuth scopes carry the `:admin` suffix and reach data for all users in the account. A User OAuth scope has no suffix, so `meeting:read` would show only the authenticated user's data. The reference recommends User OAuth, with a scope such as `meeting:write`, for a different kind of app, one in which a user manages their own meetings.

**Profiles.** Three scopes are listed for the user resource: `user:read` views a user profile, `user:write` updates user settings, and `user:master` gives full user access. Their admin versions are `user:read:admin`, `user:write:admin` and `user:master:admin`. Displaying profiles across the account calls for `user:read:admin`.

**Analytics.** The reference lists two report scopes. `report:read` views reports and analytics, and `report:master` gives full report access, with `report:read:admin` and `report:master:admin` as the account-wide forms. Viewing is enough here, so the dashboard takes `report:read:admin`.

The resulting list is:

```
meeting:read:admin
user:read:admin
report:read:admin
```